**`usage` on a Managed Agents advisor thread**

The `usage` object of an advisor thread in Claude Managed Agents (beta `managed-agents-2026-04-01`) describes one consultation between the working model and its advisor, the more capable model listed in the agent's roster. It contains the token counts `input_tokens` and `output_tokens`, and it contains `usage.list_cost`. That last field is the thread's tokens priced at the public list price of the advisor model. An application can therefore report the cost of a consultation directly from the API response.